**Anything about the egress gateway for my rollback checklist? We changed it after moving to the new self-hosted Claude Managed Agents release, and I don't remember exactly how.**

Find out what changed, because there are two separate checks.

If you added TLS for the egress gateway since the upgrade, undo it while the new release is still running. It's one of the settings that you have to undo before leaving the new release. Record that you undid it.

If you turned the gateway on after the upgrade, turn it on in the old release's configuration files as well. Those files date from before the change, and without that edit your sandboxes get their earlier network access back after the rollback.